**Reference: porting the Claude Agent SDK research agent to Fly Machines, E2B and Daytona**

The Claude Cookbook packages its Python research agent, built on the Claude Agent SDK, in `hosting/Dockerfile`. That one Dockerfile moves to five other providers (Fly Machines, E2B, Daytona, Cloudflare Containers and Vercel Sandbox) with nothing different but the deploy command. On every one of them, port 8000 is exposed and you get a URL. Session persistence is your step: mount something at `/data`, where conversations are stored. The command-line and Python ports follow.

**Fly Machines** takes three commands. Run the launch from `claude_agent_sdk/`, create the volume, then deploy:

```bash
fly launch --dockerfile hosting/Dockerfile --no-deploy
fly volumes create data --size 1
fly deploy
```

**E2B** starts from a template that you have built from `hosting/Dockerfile`. The server is started in the background, and `get_host(8000)` returns the URL:

```python
from e2b import Sandbox

sbx = Sandbox(template="research-agent")
sbx.commands.run("./hosting/entrypoint.sh serve", background=True)
url = sbx.get_host(8000)
```

**Daytona** creates the sandbox from an image named `research-agent` and executes the same entrypoint through `process.exec`:

```python
from daytona import Daytona, CreateSandboxFromImageParams

sbx = Daytona().create(CreateSandboxFromImageParams(image="research-agent"))
sbx.process.exec("./hosting/entrypoint.sh serve")
```

Note the naming difference between the two Python ports: E2B identifies the agent with `template=`, whereas Daytona passes `image=` inside `CreateSandboxFromImageParams`.